Whether the client is sync or async now determines the class of a raw response in the `anthropic` Python SDK. Under 0.x, a helper that handled `.with_raw_response` results could be annotated with one type, `anthropic._legacy_response.LegacyAPIResponse`, regardless of client. Upgrading to 1.x replaces that annotation, and the matching import, with one of two names: `anthropic.APIResponse` for a sync client or `anthropic.AsyncAPIResponse` for an async one.

```python
import anthropic

def log_status(r: anthropic.APIResponse) -> None:
    print(r.status_code)

async def log_body(r: anthropic.AsyncAPIResponse) -> None:
    print(await r.text())
```